**Who stores Claude's memory files**

When Claude saves a file for use in a later conversation, the application's code determines how it is stored. This follows from the Claude API memory tool being client-side: you implement the backend. Developers working in C#, Java, TypeScript or Python have a starting point, because the SDKs for those languages include helper classes or functions for implementing the memory backend.